**`amount` and `list_amount` on the cost endpoint**

`amount` and `list_amount` are fields on the cost endpoint of the Usage and Cost Analytics API, and they matter to Linked billing apps in Claude Platform OAuth (beta). `amount` depends on the payer. For a request that the app's organization pays for, it is the request's cost, the same measure as **Your spend** in the Claude Console. For a request that the linked customer pays for, it is 0. `list_amount` gives the request's list price whoever pays.